# Tutorial: a Go worker with a default credential and an occasional override

The goal is a background worker on the Anthropic Go SDK v2 (Claude API version `2026-10-21`) that takes its everyday credential from the deployment, but sends certain jobs with a token supplied by the job.

**Build the client with no credential option.**

```go
client := anthropic.NewClient()
```

The SDK then takes the first of these that is set, exactly as v1 ordered them: `ANTHROPIC_API_KEY`, `ANTHROPIC_AUTH_TOKEN`, `ANTHROPIC_PROFILE`, the workload identity federation variables, and finally the active profile on disk. Should the first two both be present, you get one logged warning.

**Override on the jobs that need it.**

```go
client.Messages.New(ctx, params, option.WithAuthToken(jobToken))
```

For this call alone, the token replaces whatever credential the client holds. There is no need to add `option.WithHeaderDel("X-Api-Key")`, which v1 code placed next to it.

**Keep second credentials off the constructor.** An override belongs on the request. Giving `anthropic.NewClient` any two of `option.WithAPIKey`, `option.WithAuthToken`, `option.WithConfig`, `option.WithProfile` and `option.WithFederationTokenProvider` is an error that construction can't report, since `NewClient` returns none. The worker would start normally and then fail on every request.

**Leave the defaults alone.** Don't hand the result of `anthropic.DefaultClientOptions()` to `NewClient`, which already applies it. Doing so turns the environment's credential into a passed one, so adding a credential option of your own would make two.